**Before I add the Harness plugin from the Claude marketplace, I'd like to know exactly what it exposes. How many tools does it give Claude, and what are they called?**

The Harness plugin for Claude provides 11 tools, each with a name that starts with the prefix `harness_`. In the order shown on its Claude marketplace listing, they are:

```
harness_list
harness_get
harness_create
harness_update
harness_delete
harness_execute
harness_search
harness_diagnose
harness_describe
harness_status
harness_schema
```

The listing gives the tool names only, without parameters or a description for each one. It describes the plugin as a whole as letting Claude act directly on Harness through conversation.